On a farmers' market vendor portal, the backend offers Claude several functions, and the developer is writing the dispatcher that picks which one to run and with what arguments. No text parsing is needed, because the Claude Messages API delivers the call as a `tool_use` content block with four fields:

```json
{
  "type": "tool_use",
  "id": "toolu_01T1x1fJ34qAmk2tNTrN7Up6",
  "name": "get_weather",
  "input": { "city": "San Francisco" }
}
```

The dispatcher finds the block by its `type`, which is `"tool_use"`. It routes on `name`, the tool's name as defined in the request's `tools` array. It takes the arguments from `input`, an object. It also keeps `id`, since the output goes back in a `tool_result` block whose `tool_use_id` repeats that value. In Anthropic's example on `claude-opus-5-6`, a `thinking` block comes before this block in `content`.